**`RemoteListResponse`**

`RemoteListResponse` is the object in Anthropic's Compliance API that holds metadata for one remote session, meaning a Cowork session that runs in an Anthropic-managed cloud environment. It appears in two places: the response that lists remote sessions, and the `session` field of the remote session messages response. The object carries session attributes only and has no transcript content. A session's transcript is retrieved through the messages endpoint:

```
GET /v1/compliance/apps/sessions/remote/{claude_remote_session_id}/messages
```